A developer of a chemistry homework helper turns on a beta header only inside his error handler, at the moment he resends a refused question to another Claude model. The refusals never contain the token that should make the resend cheaper.

The header is arriving too late. Fallback credit, the Claude Platform beta that lets a refused request be retried on another model without paying to cache the conversation twice, works through a credit token carried by the refusal. A refusal has that token only when its own request had the `fallback-credit-2026-07-01` beta. Adding the beta on the retry alone can't put a token on a refusal that has already happened.

The fix is to send `fallback-credit-2026-07-01` on every request that might be refused, on a supported model such as `claude-sonnet-5-6` or `claude-opus-5-5`. Fallback credit has no charge of its own, so using it adds no fee.